Claude Haiku 4.5 remains available even though Claude Haiku 5.5 has replaced it as the current Haiku. This previous-generation model has a context window of 200K tokens and a max output of 64K tokens. Thinking on Claude Haiku 4.5 is manual extended thinking, configured with `budget_tokens`. The `effort` parameter does not exist for Claude Haiku 4.5.